**A report that covers only half the files**

Darnell, a QA engineer, uses a custom helper in Claude Code to hunt for flaky tests. On a big test suite it came back with findings for about half the files, and the output was marked partial. His instinct was to rerun the whole job from the start.

The helper is a subagent, an assistant working in its own context window, and it stopped because it hit its `maxTurns` limit. When a subagent stops at that limit, Claude Code marks the returned output as partial, and Claude can resume the subagent to continue its work.

```text
Resume that subagent and have it finish checking the remaining test files
```

Resuming suits this case better than rerunning. A new invocation creates a fresh instance, whereas the resumed subagent retains its earlier tool calls, results, and reasoning.